**Q: In an MCP setup for GitHub, who talks to whom? Does my server still call GitHub's API?**

Your server sits in the middle and communicates in both directions with two parties: Claude and the GitHub MCP Server. MCP here is Model Context Protocol, the layer that provides Claude with context and tools. The GitHub MCP Server contains tools like `get_repos()`, and it is the component that connects directly to GitHub's API. It also handles all the GitHub-specific implementation details. For those tools, then, your server talks to the MCP Server, and the MCP Server is the one that calls GitHub.